Claude Desktop on third-party (3P) runs tasks, in which Claude works with files and tools on the user's device, with all their tools only on supported systems. On macOS, that means macOS 14 (Sonoma) or later on Apple silicon or Intel (x64), installed from a `.dmg` or `.pkg`. Windows needs Windows 10 build 19041 (version 2004) or later, including Windows 11, on x64 or Arm64, installed from an `.msix`. Linux support is in beta and covers Ubuntu 22.04 or later or Debian 12 or later, on x64 or Arm64, installed from a `.deb`.